**Questions and answers: the Claude Academy tutorial on delegating and scheduling in Claude Cowork**

*Where can I watch Claude Cowork handle delegated and scheduled work?*
Claude Academy offers a tutorial titled "Delegating and scheduling tasks in Claude Cowork." It is a video, and it runs 4 minutes.

*What does the video cover?*
It covers two things. One is how to prepare for a major call with Claude Cowork. The other is how to set up recurring tasks, meaning tasks that repeat and run automatically on a schedule.

*Which information does Claude Cowork draw on for the call preparation?*
Four sources of context are involved: the user's calendar, Slack, email and past meeting notes. Claude Cowork pulls context from them to help the user get ready for the call.

*Who decides when a recurring task runs?*
The user does. A recurring task in Claude Cowork follows the user's preferred schedule, and once it is set up, it runs automatically.

*What kind of work is Claude Cowork meant for?*
It is meant for complete work with multiple steps, delegated to Claude. Call preparation is an example, because it involves gathering context from several places toward a single goal.

*Who would benefit from the tutorial?*
Someone with a big call ahead and relevant context spread over a calendar, Slack, email and old meeting notes will see that case shown directly. A person who wants repeating work to run automatically will see how recurring tasks are set up.